**I'm embedding a Zoom meeting on my site with Client View. Do I have to switch on chat, polls and breakout rooms one by one?**

No, they start out on. In the Zoom Meeting SDK Web Client View, the full-page meeting interface driven by the `ZoomMtg` global object, seven boolean feature toggles of `ZoomMtg.init()` default to `true`. The Zoom plugin's `zoom-meeting-sdk-web-client-view` skill lists them: `isSupportAV` for audio and video, `isSupportChat` for in-meeting chat, `isSupportQA` for webinar Q&A, `isSupportCC` for closed captions, `isSupportPolling` for polling, `isSupportBreakout` for breakout rooms and `isSupportNonverbal` for nonverbal feedback. You set one only when you want that feature off:

```javascript
ZoomMtg.init({
  leaveUrl: '/meeting-ended',
  isSupportPolling: false
});
```